**Q: Getting `-32020`, `-32021` and `-32022` back from an MCP server. Never seen these codes. What do they mean?**

They belong to the JSON-RPC error taxonomy of modern MCP, the 2026-07-28 revision (SEP-2243 and SEP-2575). Each class pairs an HTTP status with a JSON-RPC code:

| Code | HTTP | Meaning |
| - | - | - |
| `-32020` | `400` | A required mirrored header was missing or wrong. |
| `-32021` | `400` | The request omitted a client capability the server requires. |
| `-32022` | `400` | UnsupportedProtocolVersion; supported versions are in `data.supported`. |
| `-32601` | `404` | Method not found. |

A mirrored header repeats request data in an `Mcp-*` HTTP header. Since three classes share HTTP 400, the status alone won't identify the problem. The MCP Inspector's Protocol tab renders each of these spec errors distinctly.